# Checklist: before inviting a customer to apply for EFS

This checklist is for a platform that Anthropic has told its customers apply directly for Enterprise Frontier Safeguards (EFS). For those customers, an application flow takes the place of the eligibility check, the marking of the user profile and the wait for approval. The items below cover the work up to the invitation.

**For the platform**

- [ ] The EFS terms were accepted during organization setup. This is required even if the organization already accepted the zero data retention (ZDR) terms.
- [ ] If the offering is non-promptable, the team has confirmed which customers it can serve with EFS. That check comes before any link is sent.

**For each customer**

- [ ] A user profile exists. If the customer has none, create one with the access type set to `application`, using the spelling for your tool:

| Tool | Name |
| --- | --- |
| Default | `access_type` |
| Java, PHP | `accessType` |
| C#, Go | `AccessType` |
| CLI | `--access-type` |

- [ ] If the customer serves Claude to their own customers, two user profiles are in use.
- [ ] The customer has received the "Apply from a vendor's link" instructions.
- [ ] An enrollment link is created for the user profile once the customer is ready. The exception is a customer who tells you that they already linked the user profile for their internal use.

Status checks and the setup of the customer's bucket and key come afterward.